An accountant hoping to move into data analysis has finished several unrelated tutorials over the past year. Each one ended without any hint of what to study afterward, and he has lost track of whether the pieces add up to anything useful for the job he wants.

The Learn with Coursera plugin, found in the Claude plugin marketplace, continues past the first recommendation. After it delivers content from Coursera's catalog, it maps a personalized learning path forward. According to its listing, that path is based on the user's professional context and goals.

He supplies that context early, since the plugin's first question covers the topic and how it applies to the user's role. He can describe his accounting work and his intended move there. Catalog search and content delivery depend on having the Coursera connector enabled.